**Revoking sessions in Microsoft Entra for Claude Code users**

Revoking developers' sessions in Microsoft Entra stops the refresh tokens stored by Claude Code's browser sign-in, the one used instead of the Entra broker, from working. The effect reaches beyond Claude Code: the developers' other Microsoft sign-ins end too, and Claude Desktop asks them to sign in again. Turning off the browser sign-in switch alone revokes nothing.